`output_behavior` is a setting on dream creation that version 1.62.0 of the Anthropic Ruby SDK added on 2026-08-13. It selects one of two outcomes for a dream: creating a new memory store, or updating the input store in place. Dreaming itself had been supported in the Ruby SDK since version 1.56.0, released on 2026-07-16.